`workspace_id` is an argument of `AnthropicGoogleCloud`, the Anthropic Python SDK client for Claude on Google Cloud. Its values look like `wrkspc_...`, and it can also come from `ANTHROPIC_GOOGLE_CLOUD_WORKSPACE_ID`. Whenever the client derives its URL, the workspace ID is required for every route except those under `/v1/organizations`, `/v1/user_profiles` and `/v1/compliance`. Those three are organization-level routes, sent to the project's organization endpoint, and they need no workspace ID.